**Estimating headroom from the plugin list can mislead**

Counting the results of `GET /v1/organizations/plugins` for a marketplace may overstate the room left in it, because plugins that the Plugins API does not list still count toward the cap. That cap is 1,000 plugins per marketplace in a Claude Enterprise organization. Each individual upload has its own ceilings of 200 MB of uncompressed content and 5,000 files. An organization that outgrows the plugin count or the file count should know that Anthropic is able to raise those two.